# Self-Test: Edge Cases in the Claude Compliance API Directory

Answer each item before reading the explanation.

**1. List organizations returns an `organization_type` your code has never seen. What should happen?**
Handle it as you would `null`, because Anthropic can add values. The known ones are `claude_enterprise` (claude.ai, Enterprise plan), `claude_team` (claude.ai, Team plan), and `claude_platform` (Claude Console). Any other kind, such as a claude.ai organization on another plan, has `null`.

**2. A member has `"organization_role": "user"`. Does that rule out a custom role?**
No. The field is the built-in membership level within the listed organization: `admin`, `billing`, `claude_code_user`, `developer`, `managed`, `membership_admin`, `owner`, `primary_owner`, or `user`. Custom role-based access control (RBAC) assignments form an independent axis, returned by List roles.

**3. Someone was removed from an organization an hour ago. Will List organization users show them?**
No. Removal drops a user from that list immediately. The Activity Feed still holds their history under the same `user_...` ID for the full retention window.

**4. Which parameter limits the local session list to one person?**
None exists. The local session list has no user filter and no organization filter. Read `user.id` on each session object to attribute it.

**5. List organization users returns 403 Forbidden. Name two possible causes.**
The request may have used an Admin API key (`sk-ant-admin01-...`) where a Compliance Access Key (`sk-ant-api01-...`) is required. Alternatively, the Compliance Access Key may lack the `read:compliance_user_data` scope.